**Am I right that the LSEG plugin's portfolio review command leans on YieldBook, and that the portfolio know-how sits in a separate skill?**

Yes on both counts. The `/review-fi-portfolio` command in the LSEG Financial Analytics Plugin (a partner-built plugin in Anthropic's anthropics/financial-services repository) uses three families of tools: LSEG bond pricing, YieldBook analytics and yield curve tools. In the workflow these appear as `bond_price`, the three YieldBook tools `yieldbook_bond_reference`, `yieldbook_cashflow` and `yieldbook_scenario`, and `interest_rate_curve`. For domain knowledge on portfolio analytics and scenario analysis, the command points to the `fixed-income-portfolio` skill. It also refers readers to the plugin's `CONNECTORS.md` file for the tools that are available.